**Q: I'm new to administering Claude Enterprise and keep hearing about "inference hooks." What does it actually let us look at, and where?**

Inference hooks lets an organization's compliance team inspect two kinds of content and enforce policy on them: every prompt, and every tool call response, meaning the result a tool returns after Claude calls it. Both are examined before they reach Claude. Coverage runs across Claude Enterprise surfaces, including chat, Claude Code and Claude Cowork. Anthropic introduced the feature on August 5, 2026, as inline data loss prevention (DLP) and released it in beta for Claude Enterprise customers, so the inspection takes place ahead of the model rather than after it has seen the content.